**Q: What are my options for trying a plugin in just one Claude Code session without installing it?**

There are three. Use `--plugin-dir` for a directory or `.zip` archive on disk, use `--plugin-url` for a `.zip` archive at a URL, or use an environment variable when you can't add a flag to the command.

```bash
claude --plugin-dir ./my-first-plugin
claude --plugin-url https://example.com/my-first-plugin.zip
```

The environment variable is `CLAUDE_CODE_PLUGIN_DIRS`. It lists absolute paths, Claude Code loads each one as it would a `--plugin-dir` path, and it requires Claude Code v2.1.280 or later. Project and local settings can't set it. Managed settings can turn off both `--plugin-dir` and `CLAUDE_CODE_PLUGIN_DIRS`. Point `--plugin-url` only at archives you control or trust.